**I just finished a Skill and Claude never seems to reach for it. The instructions are solid. Where should I look first?**

Start with the `description` field in the YAML frontmatter at the top of `SKILL.md`. For Agent Skills, that field is what makes discovery possible: only the name and description are pre-loaded at startup, and Claude reads the rest once the Skill becomes relevant. Check that the description does two jobs. It should say what the Skill does, and it should name the specific triggers or contexts in which to use it. Make it specific and include key terms, such as the file types or requests involved. The limit is 1,024 characters.